Suppose a project file's ID was cached on Monday, someone saved the file on Tuesday, and Wednesday's read through Anthropic's Compliance API fails with 404. The file may well be intact: each save assigns a new `claude_proj_file_...` ID, and an older one usually stops resolving. To obtain the ID now in effect, list the project's attachments:

```text
GET /v1/compliance/apps/projects/{project_id}/attachments
```